Before a client can open a WebSocket to Zoom, it has to hold a credential, and that credential must still be valid. The kind needed is an access token issued through Server-to-Server (S2S) OAuth. This requirement appears under the "Authentication" heading of `connection.md`, the WebSocket connection management guide that ships with the Zoom plugin in the anthropics/knowledge-work-plugins repository on GitHub.